### Staffing an MCP tunnel incident

*Planning our on-call rota. How many people does a compromise of a Claude Enterprise MCP tunnel need, and in which roles?*

Two, and they begin together.

- **An Owner** (the Owner or Primary Owner role) starts by archiving the tunnel, then handles every step that names the Owner.
- **The engineer who runs the tunnel stack** starts by saving the logs, handles the remaining steps, and runs the commands in each cluster and host.

Put one limit in the engineer's instructions. After saving the logs, the engineer continues only for a tunnel that has been archived. The check of each tunnel is the exception and doesn't depend on an archive.